**What `~/.claude.json` says about an organization's connection**

Before attaching `~/.claude.json` to an internal bug ticket, backend developer Hamid wants to know what it reveals. His company runs Claude Code in the terminal on a connection from the Enterprise Admin Console.

Claude Code records there where that connection sent requests. The record holds the organization's ID and no credentials. The rest depends on the setup:

- **Cloud provider**: the provider, region, project, resource, base URL host, AWS profile, and Amazon Bedrock inference profiles, which can include an AWS account ID
- **Gateway**: its host
- **Identity-provider sign-in to a gateway or Amazon Bedrock proxy, or in-app Workforce Identity sign-in**: the identity provider's address
- **In-app Entra ID sign-in**: Microsoft's sign-in address with the tenant ID

Hamid's team uses Amazon Bedrock, so he checks the inference profiles for an account ID.